Kenji, a VP of engineering, needs to show how much of the company's Claude bill comes from coding work and from Slack, leaving ordinary chat out. His developer wrote `claude_tag` by analogy with the other names.

The `products[]` filter of the Claude API's legacy `GET /v1/organizations/analytics/cost_report` endpoint selects product surfaces and defaults to all of them. It accepts `chat`, `chat_cowork_unified`, `claude-tag`, `claude_code`, `claude_design`, `claude_in_chrome`, `claude_meetings`, `cowork`, `office_agent` and `science`. The value for Claude Tag (Claude in Slack) is spelled with a hyphen: `claude-tag`.

```
GET /v1/organizations/analytics/cost_report?starting_at=2026-03-01T00:00:00Z&products[]=claude_code&products[]=claude-tag&group_by[]=product
```

Adding `group_by[]=product` puts each product on its own row. Access takes a Claude Enterprise plan and an API key with the `read:analytics` scope; for new integrations, use `GET /v1/organizations/analytics/cost`.